**Choosing which model summarizes a Claude conversation**

Suppose a conversation runs on claude-sonnet-5-6 and one turn with a thinking block is left out of two successive compactions. If either compaction ran on a model lacking preserved thinking, that turn's thinking is no longer valid, even when the later one used a qualifying model. Routing all compaction requests to claude-sonnet-5-6 avoids the problem. This is one of the conditions in the Claude API compaction beta (`compact-2026-09-04`): each compaction since the thinking was produced must run on a model with preserved thinking.